Felix, an operations assistant at a software GmbH, has to prepare paperwork for a new hire, a loan and a decision by the owners. Scanning the list of tools Claude could use for this, he notices that some document names appear twice and wants to know which ones.

The list belongs to the Legistry connector in the Claude marketplace, which lets Claude draft documents for German GmbH and UG companies. Four document types have both a create tool and a finalize tool:

```
create_arbeitsvertrag            finalize_arbeitsvertrag
create_darlehensvertrag          finalize_darlehensvertrag
create_managementvertrag         finalize_managementvertrag
create_gesellschafterbeschluss   finalize_gesellschafterbeschluss
```

An Arbeitsvertrag is an employment contract, a Darlehensvertrag a loan contract, a Managementvertrag a management contract and a Gesellschafterbeschluss a shareholder resolution. Felix's three tasks match the first, second and fourth pairs. According to Legistry's listing, Claude asks the user's permission before every change.